**Avoiding further charges on a Claude plan bought through the App Store**

To keep future charges from arriving on a Claude plan purchased in Claude for iOS, you have to cancel the subscription as a step of its own. This is easy to miss after asking for money back, because that request leaves the subscription uncancelled. Cancellation is still needed even when you have already submitted "Request a refund" to Apple for your Claude subscription.